No CLAUDE.md edit should happen until the user has seen a quality report and confirmed the changes. That rule governs the claude-md-improver skill of the CLAUDE.md Management plugin in anthropics/claude-plugins-official, even though the skill has the ability to write to those files. Its five-phase workflow places the report third, after Discovery and Quality Assessment, and leaves Targeted Updates and Apply Updates as the fourth and fifth phases.